A junior programmer found a sample workflow that chains several Zoom requests together. He is about to copy a URL path from it into his team's code and asks a colleague whether samples are the right place to get path names.

The Auto Dialer reference in the Zoom plugin for Claude (repository anthropics/knowledge-work-plugins) divides the work between two places in the plugin's rest-api skill. The file `references/auto-dialer.md` is for endpoint discovery and inventory: finding which operations exist, with their methods and paths. The skill's `examples/` directory, written as `../examples/` from the reference, is for orchestration patterns, meaning how calls are combined into a flow. The reference says not to treat the examples as the canonical source of path names.

He keeps the sample for its sequence of steps and takes each Zoom Auto Dialer API path from the reference, whose paths are generated from the official Zoom API Hub.